A business analyst at a university has just joined a pilot where engineers write specs as markdown in git while her department still tracks everything in tickets. Neither side is ready to give way, and she needs to find one record from the other. Anthropic's AI-native SDLC playbook sets "linkage" as the minimum bar for this situation.

It takes two references. All artifacts, such as the `spec.md` design spec, note the record ID from the legacy tracking system, and all legacy records contain the commit SHA, git's identifier for the commit, of the markdown file.

The playbook calls linkage a good place to start when transitioning to the AI-native SDLC, accepting that there are then two sources of truth. The two systems can coexist so long as they are linked or one is declared the source of truth.